How do you find the error code when an `ant` CLI command for customer-owned storage is refused? Nothing is hidden from you: on a refusal from the Claude Platform Admin API, the CLI prints the response body in full. This holds for requests that set up a Google Cloud Storage bucket under Enterprise Frontier Safeguards, which is in beta. Within that body, follow `error` to `details` and then to `error_code`, the field written as `error.details.error_code`.